Claude Motion animations start out private to the person who created them. To share one, the creator opens the animation and clicks "Share." Each animation is an artifact saved in the **Artifacts** tab. Claude Motion is Claude's feature for turning content into short animations, and it is in beta on Team and Enterprise plans.